**`error_code` values in the Claude API's External Storage beta**

`error_code` is the field that identifies each error details object defined for External Storage, the Claude API's beta for buckets registered from an organization's own cloud account. For example, `BetaGrantRequiredErrorDetails` carries `error_code: "grant_required"`. The codes include:

```
external_storage_in_use
external_storage_in_workspace_policy
external_storage_not_available
grant_required
invalid_storage_arn
provider_not_allowed
storage_already_registered
storage_attach_limit_reached
storage_capacity_reached
```